**Q: I'd rather read the finished Kotlin MCP weather server than assemble snippets. I looked where the Python one lives. Where's the Kotlin code?**

It is in the Kotlin SDK's own repository. The complete code for the Kotlin Model Context Protocol (MCP) weather server is in the `samples/weather-stdio-server` directory of `modelcontextprotocol/kotlin-sdk` on GitHub:

https://github.com/modelcontextprotocol/kotlin-sdk/tree/main/samples/weather-stdio-server

The Python weather server is kept elsewhere, under `weather-server-python` in `modelcontextprotocol/quickstart-resources`.

Building the Kotlin server requires JDK 17 or higher. It uses MCP protocol version 2025-11-25, so clients that also support that version can connect, while clients that support only 2026-07-28 cannot.